**Making previews use a custom dev command**

Some apps start with a custom dev command, and previews in Claude Desktop's Code tab have to be told about it. Claude builds the first preview server configuration by looking at the project, so there is no need to write one from scratch. To adjust it for a custom command, edit `.claude/launch.json` until it reflects how the app is run. Keep in mind that an SSH session can't use the preview servers configured this way.